**`thinking.display` value `"updates"`**

`"updates"` is a third value accepted by `thinking.display`, in beta with the `thinking-display-updates-2026-08-18` header. Under this value, reasoning comes back with an empty `thinking` field, just as it does under `"omitted"`. The difference concerns progress updates, the short notes that Claude Fable 5.1, Claude Mythos 5.1, and Claude Fable 5 write between tool calls. Those come back as text, with at most one `thinking` block before a tool call.